The NIH/FDA protocol template in Anthropic's Clinical Trial Protocol skill lists recruitment details to consider including in Section 5.5, "Strategies for Recruitment and Retention," or in the manual of procedures (MOP). Among them are the anticipated accrual rate, the anticipated number of sites and participants to be enrolled from the U.S. and outside the U.S., and the source of participants, such as an inpatient hospital setting, outpatient clinics, a student health service or the general public. The list also covers recruitment venues and how potential participants will be identified and approached.